The longest maximum session length that a Claude Enterprise organization can pick is 28 days, and the shortest is 1 day. Between them sit 7 days and 14 days. A 3-day limit is not on the Enterprise list, although Console Admins can choose it. These four Enterprise values come from the dropdown for Shortened session length, found in the organization's Security section.